Noor builds embedded firmware and currently copies hard questions into a separate chat with a stronger model, then pastes the answers back. She wants Claude Code to bring in that model for her, but the right moment varies by job.

Claude Code has four ways to combine model strengths, which differ in when the stronger model runs:

- **Advisor tool** (deprecated): at decision points mid-task, when Claude calls it for guidance.
- **`opusplan`**: during plan mode, within `opusplan` limits, starting when she enters plan mode. It then switches to Sonnet for execution.
- **Subagent with `model` set**: for the entire delegated subtask, whether Claude delegates or she invokes the subagent.
- **`/model`**: from the next request onward, after she switches models.

For a design that needs careful planning up front, `opusplan` matches. For a self-contained driver review, a subagent fits. When every turn is hard, she switches with `/model`.